A bike-repair shop's PHP site sends customer descriptions of odd noises to Claude. The developer has been dumping the whole response object onto the page to see the answer, and now he needs only the words.

In the Anthropic PHP SDK, a message returned by `$client->messages->create(...)` holds its content as blocks in `$message->content`. The reply text lives in a block of class `\Anthropic\Messages\TextBlock`, in its `text` property. Searching the blocks by class finds it:

```php
$textBlock = array_find($message->content, static fn ($block): bool => $block instanceof \Anthropic\Messages\TextBlock);
echo $textBlock?->text;
```

The first line tests blocks with `instanceof` and keeps the one that is a text block. The second line prints its text. Because it uses the null-safe operator `?->`, the code does not fail if no text block was found and `$textBlock` is `null`.